Two separate proxies can be involved in one MCP tunnel deployment for Claude Enterprise, and they are easy to confuse. One belongs to the tunnel stack itself and is called `mcp-proxy`. The other belongs to your network: an HTTP forward proxy, possibly a TLS-intercepting one, that outbound connections pass through. The stack's tunnel client and setup component are able to reach Anthropic by way of that second one, the forward proxy.